**Q: I assumed that running Claude as an autonomous agent means writing my own tool loop and standing up a sandbox. Is that still required?**

Not if you use Claude Managed Agents (beta). It supplies both the harness and the infrastructure for running Claude as an autonomous agent, so there is no need to build the agent loop, the sandbox, the tool execution layer or the runtime yourself. What you get is a fully managed environment in which Claude can read files, run commands, browse the web and run code securely.

Writing your own loop remains an option when you want that degree of control, and the Messages API, with its direct model access, is the route for it.